**Research preview: the status of MCP tunnels on Claude Platform**

"Research preview" is the release stage of MCP tunnels on Claude Platform. A developer tries the feature by requesting access through the form at https://claude.com/form/mcp-tunnels. Claude Enterprise has tunnels too, but they are documented separately and come with their own tunnel credentials. The access token obtained through Workload Identity Federation and the `Authorization`, `anthropic-version` and `anthropic-beta` header values used with the Tunnels REST API describe Claude Platform only.